An engineer maintaining an internal API gateway at a real estate listings company labels each outbound route with notes about how its data is handled. A colleague has just shipped an agent that rewrites property summaries until they meet a written standard, and the engineer needs to know which paths to label.

The colleague's feature is outcomes in Claude Managed Agents, a beta feature (header `managed-agents-2026-04-01`) in which a grader checks the agent's work against a rubric. Its data handling status applies to three endpoints:

- `/v1/agents`
- `/v1/sessions`
- `/v1/environments`

Each of them gets the same label: not eligible for HIPAA, and not eligible for zero data retention (ZDR) except for self-hosted Managed Agents under Legacy ZDR. The label can also record that sessions are stateful and that transcripts persist until deleted.